A backend that accepts requests from the Claude Office add-in with Entra authentication fetches its signing keys (JWKS) from `https://login.microsoftonline.com/<tenant-id>/discovery/v2.0/keys`. It expects the issuer `iss` to be `https://login.microsoftonline.com/<tenant-id>/v2.0`, the audience `aud` to equal the app's Application ID URI (`api://<app-guid>`), and `scp` to hold the exposed scopes separated by spaces. The claude-for-msft-365-install plugin lists these checks for the bearer token in the `Authorization` header, sent when `entra_scope` or `gateway_auth_source=entra` is configured.